**`wait` and `tool_choice`**

`wait`, the tool declared with type `wait_20261101` for async tools on the Claude API, is counted among the request's tools like any other entry in `tools`. Where forced tool use is allowed, a `tool_choice` of `any` can therefore pick it, and a `tool_choice` of `tool` can name it. On a model that supports async tools, Claude can also call `wait` in any response, including when no call is running. Your application has to answer those wait calls.